**I'm putting training videos in my MCP App for Claude. Can viewers just hit the player's full-screen button? And would it help to move the player onto my own site and embed that in an iframe?**

Don't count on that button in either arrangement. Plan for `Element.requestFullscreen()` to fail in views, which are the rendered instances of your MCP App's UI in Claude, and in embedded sites, the websites that a view loads in an `<iframe>`. An embedded site inherits the sandbox of the view around it, so moving the player to your own site doesn't make the call dependable. Design the layout so that people can watch the video without the player's full-screen button.